A design studio's project channel moves fast, and Elena, the producer, spends the end of each day scrolling back to work out what was decided and who is stuck. She pastes her notes into a message that is often late.

Claude Tag can produce this as a routine, meaning recurring work that Claude runs on a schedule and posts in the channel. One type of routine is the weekly or daily report. It can be a status digest, a summary of decisions made, or a list of what is blocked or waiting.

Elena sets up a daily report with one message:

```
@Claude every weekday at 5pm, read today's messages in this channel and post two lists: decisions made, and what is blocked or waiting.
```

A weekly version works the same way, with a single day named in the message.